Small text-only skills are easiest to ship to the Claude for Office add-in as inline base64 `content` in the bootstrap endpoint's per-user response. Once the skills are zips with images, or the base64 starts swelling the response, a link works better. The link has to carry its own authorization in a signature (S3, GCS or Azure SAS), since the add-in issues a plain GET without auth headers and then detects zip or `SKILL.md` text. That presigned link goes in the skill's `url` field.

```json
{
  "name": "deal-memo",
  "url": "https://yourbucket.s3.amazonaws.com/skills/deal-memo.zip?X-Amz-..."
}
```